Two similar words trip up a developer at a golf course management company. His summary of Claude's Slack settings merges every origin containing "default" into one bucket, so managers can't tell which values the company chose and which nobody touched.

The Claude Tag API, in beta for Claude Enterprise organizations only, keeps them apart. A channel read with `include_inherited` set to `true` returns `sources`, which names each value's origin. Type `slack_default` means that the organization set the value in its Slack defaults, the organization-wide values in claude.ai. Type `default` means that no level sets it, so the built-in value applies.

```json
{
  "sources": {
    "instructions": [{ "type": "slack_default" }],
    "guest_policy": { "type": "default" }
  }
}
```

In this excerpt, the company wrote the instructions and the guest policy is built in. Compare the type exactly, since a substring match on "default" catches both.